Two columns in the eval report for a greeting-card verse writer look nothing alike, and the developer wonders whether one is misconfigured. The warmth column holds pairs of numbers joined by a plus-minus sign, while the column for fitting on the card reads `67% (2/3)`.

Both are correct, because Claude Platform's hillclimb report formats each cell by metric type. Warmth is a float metric, a continuous score, so it displays as `mean ± sd`: the average and the standard deviation. Fitting on the card is a binary metric, either passed or failed. When a binary metric runs with `reps > 1`, meaning that each case was repeated more than once, the cell shows the rep-level pass rate. Here `67% (2/3)` says that two of the three repetitions of that case produced a verse short enough.